`api_key_sensitive_actions_enabled` is the update that the Compliance API's Activity Feed records when someone changes the Claude Console setting **Allow API keys to perform sensitive actions**. It appears in `claude_organization_settings_updated`. The setting it tracks decides whether API keys can send Admin API requests that change who has access, weaken an organization's protections, or move its data.